**Claude Code: AWS, Google Cloud and Microsoft Foundry credential messages**

`AWS credentials expired or invalid`, `AWS authentication failed`, and `Could not load AWS credentials` are Claude Code authentication errors about AWS. The Google Cloud counterparts are `Google Cloud credentials expired or invalid`, `Google Cloud authentication failed`, `Could not load Google Cloud credentials`, and, on Google Cloud's Agent Platform, `Could not load the default credentials`. `Microsoft Foundry authentication failed` is the Microsoft Foundry message in the same authentication category.